`restock`, the reordering skill in Anthropic's Small Business plugin, names a rule from `inventory-planner` about gaps in availability: "An out-of-stock period is not zero demand." The skill calls it suppressed demand instead. Its stated reason is that treating such a period as zero under-orders the item forever. `inventory-planner` does the underlying math, and `restock` restates the rule because it matters enough to name in the chain.